Reviewing a marathon-training planner, an engineer spots `httpx.Client` still being built in a module that feeds the Claude client, although the app runs on the `anthropic` Python SDK 1.x. She expects a mismatch, since 1.x raises `TypeError` when an old `httpx` client is passed as `http_client=`. The app works anyway.

The explanation is at the top of the entry point, where `httpx2.alias_httpx()` runs first. From then on, `import httpx` returns the `httpx2` module itself. `httpx2` is the maintained fork of `httpx` that SDK 1.x uses, so the app and the SDK share the same classes.

```python
import httpx2

httpx2.alias_httpx()

import httpx
print(httpx.Client is httpx2.Client)  # True
```

This holds only when the call precedes any import of `httpx` or `httpcore`; otherwise it raises `RuntimeError`. It is also restricted to applications, not libraries.